**What does "governed request" mean in Inference hooks, and can I write rules against the system prompt or tool definitions?**

A governed request is an inference request behind a user's conversation or session in your Claude Enterprise organization. Anthropic sends these to your AI security server, which allows or denies them before the model runs.

Rules against system prompts or tool definitions won't work, because neither is ever included in what your server receives. There is a softer gap as well: content that a user provides outside a message might not be inspected. Saved preferences, project instructions, project documents and selected code all fall into that group, so don't assume that your server evaluates them.